`OnPreviewVideoReceived` is the WPF preview handler in `MainWindow.xaml.cs`, from the Zoom plugin's Video SDK Windows guide in Anthropic's knowledge-work-plugins repository. When `Dispatcher.CheckAccess()` is false, it re-dispatches itself with `Dispatcher.BeginInvoke` and returns. Once on the UI thread, after a frame-throttling check, it assigns a non-null frame to the WPF Image control `SelfVideoImage`.

```csharp
private void OnPreviewVideoReceived(object sender, VideoFrameEventArgs e) {
    // WPF uses Dispatcher instead of InvokeRequired
    if (!Dispatcher.CheckAccess()) {
        Dispatcher.BeginInvoke(new Action<object, VideoFrameEventArgs>(OnPreviewVideoReceived), sender, e);
        return;
    }
    
    // Frame throttling (~30fps)
    if (DateTime.Now - _lastPreviewVideoUpdate < _videoUpdateInterval) return;
    _lastPreviewVideoUpdate = DateTime.Now;
    
    if (e.Frame != null) {
        SelfVideoImage.Source = e.Frame;  // WPF Image control
    }
}
```